**Does the final response after a pause contain Claude's whole turn?**

*After continuing a `pause_turn` twice, I displayed only the last response, and the earlier searches were missing. Isn't the last one cumulative?*

It isn't. In the Messages API, `pause_turn` is the stop reason for a server-tool loop that reached its iteration limit, and continuing it spreads one turn over several responses. The last of these holds only the final part of the turn.

Keep the paused responses as well whenever you want to display the entire turn or carry the conversation further. A helper function that returns just the last response leaves those earlier parts out of its return value, so have it also return or store the paused content.